Say a Claude API system prompt gives one formatting instruction near the top and a conflicting one near the end. A useful latency note names those two places, identifies the issue as a contradiction pattern, and describes the edit that resolves it. The note claims no gain, because two pieces of evidence are still missing: an eval confirming unchanged quality and a timing confirming a shorter wait. Location, pattern and proposed edit are the form that `/claude-api prompt-audit` findings take inside `/claude-api latency-optimize`.